Sofia is writing her startup's release checklist. Their Claude agent passed an automatic check on the day it was created, but it has changed a lot since, and she isn't sure when or how to check it again.

The Agent SDK Development Plugin's verifier agents, `agent-sdk-verifier-py` for Python and `agent-sdk-verifier-ts` for TypeScript, are meant for three moments: after creating a new SDK project, after modifying an existing SDK application, and before deploying one. The first happens automatically when `/new-sdk-app`, the plugin's project creation command, finishes. For the other two, a request triggers the agent:

```
"Verify my Python Agent SDK application"
"Verify my TypeScript Agent SDK application"
"Check if my SDK app follows best practices"
```

Sofia's checklist can call for one of these requests after changes and again before deployment.